**`CLAUDE_CODE_FORCE_STRIKETHROUGH`**

`CLAUDE_CODE_FORCE_STRIKETHROUGH=1` forces Claude Code to render `~~text~~` in Claude's responses as strikethrough. It is meant for a terminal that supports strikethrough but is not auto-detected, for example over SSH without `TERM_PROGRAM` forwarded. Without the variable, an undetected terminal shows the literal `~~` markers instead of struck-through text.

```bash
export CLAUDE_CODE_FORCE_STRIKETHROUGH=1
claude
```